The Orla connector for Claude provides 18 tools for working with books kept in the Orla bookkeeping service. Ten of them are shown here, with the six listing tools last:

```
orla_book_transaction
orla_amend_transaction
orla_set_budget
orla_add_shared_expense
orla_list_accounts
orla_list_budgets
orla_list_categories
orla_list_payments
orla_list_shared_expenses
orla_list_transactions
```

The listing tools cover accounts, budgets, categories, payments, shared expenses and transactions. All of the connector's tool names begin with the prefix `orla_`.